**`CLAUDE.md` in Claude Code GitLab CI/CD**

`CLAUDE.md` is a file you create at the repository root to define coding standards, review criteria and project-specific rules. With Claude Code for GitLab CI/CD, currently in beta, Claude reads this file during its runs in your pipeline jobs. When it proposes changes, it follows the conventions written there.